A community college instructor, Tomás, wants lab exercises on calling Claude from Python. His students fall behind at different speeds, and he has no class time to teach an extra library first.

The Building blocks code-along in Anthropic's `anthropics/cwc-workshops` repository suits that constraint. Each of its six programs is a single Python file written against the plain Messages API. There is no framework and nothing to set up beyond the SDK. Every step stands alone, so a student who is behind can skip to the next file.

The routine never varies:

1. Run the file.
2. Read what it printed, guided by the README's "Watch for" note.
3. Change the one line marked `CHANGE ME` near the top.
4. Run it again.

The first exercise starts like this:

```bash
python 01_code_execution.py
```

The materials are not maintained.